Lars runs an all-day virtual help desk for a hardware co-op and does not want the room to close during slow afternoons. In the Zoom Video SDK for Linux, `ZoomVideoSDKSessionContext`, the struct passed to `joinSession`, has a field called `sessionIdleTimeoutMins`. It sets the session idle timeout in minutes. The default is 40, and a value of 0 means the session never times out, which is what Lars picks. He also wants multiple streams to load automatically. The bool for that is spelled `autoLoadMutliStream`, with "Mutli" rather than "Multi", so his code must copy that spelling. Both fields appear this way in the Linux API reference of the partner-built Zoom plugin for Claude.

```cpp
void configure(ZoomVideoSDKSessionContext& ctx) {
    ctx.sessionIdleTimeoutMins = 0;  // 0 = never timeout, default 40
    ctx.autoLoadMutliStream = true;
}
```